**What exactly happens if I pass `europe-west1` as the region for Claude on Google Cloud, and when is that the right call?**

Naming a specific region selects a regional endpoint. On Claude Models on Google Cloud (Google managed), such an endpoint sends your requests to the named region and nowhere else. Both `"europe-west1"` and `"us-east5"` are examples of regional values.

The host follows the pattern `{region}-aiplatform.googleapis.com`, so your example becomes `europe-west1-aiplatform.googleapis.com` in a cURL request.

Regional endpoints are intended for single-region data residency or strict compliance mandates. Two conditions come with them: they serve only Claude Sonnet 4.6 and earlier models, and on Claude 4.5 and later models they cost 10 percent more than the global endpoint.